**What a threshold breach does in a stepped MCP load run**

When a multi-stage MCP Inspector load test has a threshold, such as a maximum p99 latency, each stage is checked separately and the failure message identifies the earliest stage that broke it. The default is to carry on through the remaining stages and exit `10` at the end. An early stop of any kind finishes the whole run, not only its current stage. To make a breach one of those stops, add `--load-stop-on-breach`, which needs a threshold set and records `threshold_breached` in `stoppedEarly.reason`.